**Q: New to advisors here. I sent a message while my agent was consulting one, and nothing happened for a while. Was it dropped?**

A delay at that point is normal. In Claude Managed Agents (beta, header `managed-agents-2026-04-01`), a thread that consults an advisor model, a model that it asks for advice, keeps the status `running` during the consultation. A message can wait until the advice arrives, and that holds in a session with async tools.

Async tools also have a boundary here. They don't apply to the advisor's own thread, and they don't apply to the thread that performs an outcome evaluation.